**Worked example: seven credit metrics from one set of figures**

A user asks Claude for credit analysis on a template, which triggers the credit instructions of the 3-statement-model skill in the model-builder plugin of Anthropic's anthropics/financial-services repository. Without such a request or an explicit template requirement, the skill would have Claude skip this work. The metrics go on the Balance Sheet tab.

The company is hypothetical, with figures in $ millions: Total Debt 600, Cash 150, Total Equity 400, Current Assets 300, Inventory 90 and Current Liabilities 150. EBITDA (earnings before interest, taxes, depreciation and amortization) over the last twelve months (LTM) is 200, and Interest Expense for the same period is 40.

| Metric | Skill's formula | Arithmetic | What it measures |
|---|---|---|---|
| Total Debt / EBITDA | Total Debt / LTM EBITDA | 600 / 200 = 3.0x | Leverage multiple |
| Net Debt / EBITDA | (Total Debt - Cash) / LTM EBITDA | 450 / 200 = 2.25x | Leverage net of cash |
| Interest Coverage | EBITDA / Interest Expense | 200 / 40 = 5.0x | Ability to service debt |
| Debt / Total Cap | Total Debt / (Total Debt + Equity) | 600 / 1,000 = 60% | Capital structure |
| Debt / Equity | Total Debt / Total Equity | 600 / 400 = 1.5x | Financial leverage |
| Current Ratio | Current Assets / Current Liabilities | 300 / 150 = 2.0x | Short-term liquidity |
| Quick Ratio | (Current Assets - Inventory) / Current Liabilities | 210 / 150 = 1.4x | Immediate liquidity |

Subtracting cash lowers the leverage figure from 3.0x to 2.25x, and removing inventory takes the liquidity figure from 2.0x to 1.4x.